**Rehost, Refactor, Rewrite, Replace: A Comparison**

Anthropic's article "COBOL Modernization with AI: Breaking the Cost Barrier" says most efforts to update a legacy COBOL application pick from four approaches. Whichever is chosen, modernization means preserving the business logic that the system has accumulated over decades.

| Approach | What happens | What Anthropic notes |
|---|---|---|
| Rehost | The COBOL moves unchanged onto cheaper infrastructure. | It is fast, but the maintainability problem remains. |
| Refactor | The code is restructured. | Its behavior does not change. |
| Rewrite | The code is converted to a modern language like Java or Python. | It has the highest payoff and, historically, the highest cost and risk. |
| Replace | The system is swapped for a commercial product. | It is an option when such a product fits. |

Rewriting stands apart from the other three. It offers the largest return, it has historically carried the most expense and danger, and Anthropic identifies it as the path whose economics AI changes most.

The article's central argument concerns where the money goes. Cost has historically blocked COBOL modernization, and the costliest step is working out what the existing code does. Anthropic holds that legacy modernization stalled for years because understanding old code cost more than rewriting it, and that "AI flips that equation." The company's claim about timelines is that teams using AI can modernize a COBOL codebase in quarters instead of years.